Mei Ling has several Claude Code instances working together on an online store, and the one handling checkout tests is heading in the wrong direction. She wants to stop it and redirect it herself rather than relay a note through the coordinating session.

In an agent team, the experimental Claude Code feature enabled with `CLAUDE_CODE_EXPERIMENTAL_AGENT_TEAMS=1`, the lead's terminal lists teammates in the agent panel below the prompt input. The up and down arrows select a teammate. Enter opens the selected teammate's transcript so she can message it directly. Escape clears the selection.

Escape does something different once a transcript is open: while she is viewing a teammate's transcript, it interrupts that teammate's current turn. So Mei Ling arrows to the checkout teammate, presses Enter, presses Escape to interrupt it, and types new instructions.